Raising a price for a few specific nights counts as a promotion in the merchant agent of Anthropic's commerce-agents repository, because scope rather than direction picks the tool. Anything confined to certain dates or nights goes through `stage_promotion`, while a base price change that applies from now on goes through `stage_price_update`. An operator's directed move that lacks dates belongs to the second tool: it is staged without delay, its note records the assumption, and Claude offers a conversion to a date-bound promotion when dates are known. The pricing-promotions skill sets this rule.